A contractor joins a marina-management software team and is told to "hook up our AWS key to Claude." He has done this before for a Claude Enterprise client and reaches for the same AWS KMS steps. Then he notices **Account managed by AWS** in the Claude Console sidebar.

That label identifies Claude Platform on AWS. The job is customer-managed encryption keys (CMEK), in which Anthropic encrypts certain data at rest with a key the customer creates and controls. For this product the key does sit in AWS KMS, but the instructions differ: Claude Platform on AWS has a dedicated CMEK setup page, separate from the AWS KMS page meant for Claude Platform and Claude Enterprise. The required role is Admin. He switches to the dedicated page and asks for an Admin to perform the setup.